A film-recommendation app on the Claude API has an eval whose judge always sees the new prompt's answer first, and whose sampling of cases changes on every run. The auditing developer writes both up as tickets and prepares to move on.

Anthropic's eval health checklist says to offer to fix, not just flag: where a finding amounts to a small change, the auditor makes it. Its examples of such changes are:

- adding a `status` field;
- pinning a seed;
- normalising before comparing;
- randomising A/B, the order of the two answers being compared;
- re-drawing the split between train and test cases.

Both tickets match entries on that list. The developer randomises which answer the judge sees first, pins the seed used for sampling, and reports the two findings together with the changes already made.